**Rotating the credential encryption key on self-hosted Claude Managed Agents. How does the server read what the old key encrypted?**

You give it the old key as a retiring key. `store.credentials_encryption_keys_retiring` holds earlier encryption keys that the server can still decrypt with while a rotation is underway. It is environment only, so set `CMA_STORE__CREDENTIALS_ENCRYPTION_KEYS_RETIRING`; placing the setting in the YAML settings file stops the server from starting.

Retiring keys don't work alone. The setting needs `store.credentials_encryption_key` (`CMA_STORE__CREDENTIALS_ENCRYPTION_KEY`), the key that encrypts stored credentials in the database, to be set as well. Both settings have no default and apply only with `store.backend: postgres`.